Inventory staff at a garden-supply retailer use an assistant built on the Claude API, and its developer spots declined requests by scanning each reply for phrases like "I can't help with that." She is about to add batch processing for product descriptions and a Managed Agents workflow for reordering stock, and she wonders whether the phrase list will keep working there.

On Claude Platform, a declined request is called a refusal, and a refusal response has fields of its own, so her code can check those fields and drop the phrase list. Refusals also appear outside single calls: they show up in batches, in threads, in compaction and in Managed Agents. Anthropic's reference on refusal responses describes the fields, when a refusal arrives, and how it shows in each of those four places. She should plan refusal handling for the batch job and the agent, too.